**If we enable tenant usage keys today, do we only see data from today on? And what about organizations we deactivated?**

History is available, and so are deactivated organizations. In Claude for Government, a tenant usage key (beta) reads usage and estimated cost across a tenant's organizations through the Analytics API. As long as the **Tenant usage keys** setting is on for the tenant, the key can read every organization in that tenant that isn't excluded, whether the organization is active or deactivated.

The key can also read usage from before the setting was turned on, so enabling it now doesn't limit you to future days. The exception is excluded organizations, meaning ones whose own Config settings keep them out of these keys.